**First time doing a pipeline review in Claude Cowork. How do I give it my files, and where does the output end up?**

Gather what you'll use into a single folder on your machine: this week's pipeline export, last week's review doc, and your stage definitions. Then point Claude Cowork at that folder, which becomes the working folder. A folder named `Pipeline / 2026-W17` might hold:

```
pipeline-export-W17.xlsx
review-doc-W16.docx
stage-exit-criteria.pdf
```

Cowork reads its inputs from there, and the results go to the same place. The scored sheet and the review doc are both written back into the working folder, next to the files they were built from.